A main agent that calls several subagents as tools should receive the same kind of answer from each of them: what the subagent concluded, which data supported that, what actions it took, and how confident it is or what caveats apply. UI events are kept out of that answer and sent over their own channel. Anthropic's single-agent-loop-kit fixes this common shape, in step 4 of its skill, with the file `templates/subagent_response.schema.json`.